`detection_timeout` and `execution_time_exceeded` signal different overruns in the Claude API code execution tool. The first is a status message found in the output of a normal code execution result, next to a non-zero `return_code`. It means one Python cell passed the 90-second wall-clock limit in programmatic tool calling, where sandboxed code calls the request's other tools. The second is an error code, which the API returns when an entire tool call goes beyond the maximum execution time.